At a virtual career fair, everyone piles into the room of one popular employer while the other rooms sit empty. Priya, who maintains the fair's Windows app, needs a ceiling on how many people fit in each group.

The Zoom plugin's breakout rooms example for the Zoom Windows Meeting SDK caps room size with two fields of `BOOption`, the struct of breakout room settings. One field switches the limit on and the other holds the number: `IsUserConfigMaxRoomUserLimitsEnabled` is set to true, and `nUserConfigMaxRoomUserLimits` carries the maximum users per room, which is 10 in the example. The struct then goes to `SetBOOption` on `IBOCreator`, the Creator role interface that the host receives.

```cpp
BOOption option;
option.IsUserConfigMaxRoomUserLimitsEnabled = true;
option.nUserConfigMaxRoomUserLimits = 10;
bool success = creator->SetBOOption(option);
```

Priya can read the returned bool to confirm that the options were set.